An engineer on a lab-notebook assistant compares a flagged conversation in storage with the app's own log of the same call. They differ. An uploaded PDF shows up as a stand-in, the reasoning blocks are gone, and the credential for a tool server is blanked out. He suspects a corrupted file.

Nothing is broken. In Enterprise Frontier Safeguards (beta) on Claude Platform, the file is a Transcript, a readable copy of one message in a Safety Case (Anthropic's request that a team investigate certain messages). A Transcript is not an exact copy. Anthropic redacts MCP server tokens and removes thinking blocks, and an image or a document can appear as a placeholder.

His review tool should therefore not test for byte-for-byte equality with the original. To line the two records up, it can use the Transcript's `id`, which is the message ID.